# Thinking and Effort on Claude Sonnet 5

Claude models have two different thinking modes, and they differ in who decides how much thinking happens. In *extended thinking*, the manual mode found on earlier models, the developer sets the amount through `budget_tokens`. In *adaptive thinking*, the model makes that decision itself, and the developer influences it through the `effort` parameter. Claude Sonnet 5 (`claude-sonnet-5`) belongs to the second group: its thinking is adaptive and is on by default.

Effort is therefore the control to reach for when a Claude Sonnet 5 workload needs deeper or shallower thinking. When no level is chosen, the default is `high`, both on the Claude API and in Claude Code. The level does not have to be the same across an application, because each workload can have its own.

That `high` default is not shared by most current models. On the Claude API the lineup looks like this beside the legacy Claude Sonnet 5:

| Model | Thinking | Default effort |
| :-- | :-- | :-- |
| Claude Fable 5.2 | Adaptive, always on | `high` |
| Claude Opus 5.6 | Adaptive, always on | `medium` |
| Claude Sonnet 5.6 | Adaptive, always on | `medium` |
| Claude Haiku 5.5 | Adaptive | `medium` |
| Claude Sonnet 5 (legacy) | Adaptive | `high` |

Only Claude Fable 5.2 matches Claude Sonnet 5 on default effort, and only Claude Haiku 5.5 matches it in being adaptive without the always-on label.

A separate family of request settings is closed on Claude Sonnet 5. The sampling parameters `temperature`, `top_p`, and `top_k` are not accepted, and a request that includes any one of the three returns a 400 error.